**The `OrganizationInvite` object returned by Create Invite**

`OrganizationInvite` is the object that the Claude API returns from `POST /v1/organizations/invites`. Its `type` is always `"invite"`, and `id` identifies the invite. `email` and `role` describe the invited user, `status` gives the invite's state, and `created_by` says who sent it. `rbac_group_ids` lists the RBAC group IDs recorded on the invite and is `[]` when there are none. Three fields are RFC 3339 datetime strings: `invited_at` for creation, `expires_at` for expiry, and `accepted_at` for acceptance, which can be null.